**Before handing an agent a username and password**

Read Anthropic's guidance on mitigating jailbreaks and prompt injections first. The reason is that prompt injection is more likely to lead to bad outcomes when Claude operates an application that requires login. If the task still needs Claude to sign in through the computer use tool on the Claude API, place both values in the prompt and enclose them in XML tags; `<robot_credentials>` is one suitable tag name.

```text
<robot_credentials>
username: example_account
password: example_password
</robot_credentials>
```